**Labeling results when browser calls mix with other tools**

An application might run the bash tool or its own tools alongside Claude's browser actions. Results for the browser's member tools, such as `navigate` and `screenshot`, need a label, while results for the other tools must go without it. The Claude API returns `invalid_request_error` if the label is missing from a member result, holds another value, or shows up on a non-member result. For the browser use tool (`browser_toolset_20260801`), that label is this exact field:

```json
"toolset_name": "browser"
```